Stale data, not untested code in production, was the cost when many job results went unrecorded. CI (continuous integration) did run on the affected pull requests, Sachin Malhotra emphasized; the test-choosing selector simply lacked some results, so it mostly scheduled tests already known to be highly flaky or failing across the board. The gaps arose on the several occasions when lag passed one hour, after daily restarts had slowly pushed Anthropic's test selection service further behind.